**Do I need two separate agents, one for the web and one for desktop apps, with my own router between them?**

No. With the beta browser and computer toolsets in the Claude Python and TypeScript SDKs, one tool runner (the SDK helper that runs the agentic loop) can hold both. Put your browser toolset instance and your computer toolset instance in the same `tools` list, as in `tools=[browser, desktop]` in Python or `tools: [browser, desktop]` in TypeScript.

Routing is already handled. Every call Claude makes carries a `toolset_name` field whose value is `browser` or `computer`, and the tool runner uses it to send the call to the instance that matches. You still supply the drivers that operate the actual browser and desktop.